# Questions and Answers: Reading the Zoom Plugin's Android Reference Map

The Android Reference Map is a file in the Zoom plugin, a partner-built Claude plugin for Zoom integrations in Anthropic's knowledge-work-plugins GitHub repository. It describes the Zoom Meeting SDK for Android.

**How much material stands behind the map?**
Its crawl coverage snapshot, a count of the pages captured from each site, shows `1003` API reference pages and `70` docs pages.

**Where does one enter the captured API reference?**
The map's key entry pages are `index.md`, `annotated.md`, `classes.md`, `files.md` and `hierarchy.md`, followed by the function pages: `functions.md` with `functions_*`, then `functions_func_*` and `functions_vars_*`.

**Does the map cover breakout rooms or raw data?**
Yes. Breakout room and webinar interfaces form one of its notable API surface areas, and raw data helpers and delegates form another. The remaining three areas are meeting lifecycle and service controllers, audio/video/share controllers, and AI Companion / smart summary interfaces.

**Why might an old helper name still appear next to a newer interface?**
The map lists this as a drift signal, meaning a sign of change in the SDK to watch for. In its words: "Legacy helper names retained with new parallel interfaces." The older names were kept while new interfaces were introduced in parallel.

**Which interfaces does the map flag as new?**
Its other drift signal names three newly added kinds of interface: `AI Companion`, `smart summary` and `avatar`.